# Four misconceptions about managing a Linked billing app

Linked billing is a beta Claude API feature in which your customers pay for the Claude usage in your product through their own Claude organization. Your product is registered in the Claude Console as an OAuth app, and one service account, the operator, is the only account that can bill linked customers.

**"Testing requires a second app."** It doesn't. A new app starts in testing, so the production app and its test users are enough to try linking. Registering a separate test app is allowed, and that app gets its own connections, test users, status, and operator service account.

**"Customers can be carried over to a replacement app."** A connection works only with the app that the customer linked. Keep the feature on one production app for as long as you offer it.

**"Archiving the operator is about the same as changing it."** The two differ widely. After a change, the new operator can still bill linked customers, unless you turned off operator-only authentication, and only customers whose tokens you use have to link again. After an archive, nothing bills as your app until it has a new operator, and every customer is unlinked and links again.

**"Once the Console offers Delete app, the app is finished."** When the operator is archived, the Console reports that the service account no longer exists and displays a **Delete app** button. Deleting isn't necessary. `auth.claude.com` refuses the app's code exchanges only until a new operator service account is selected. The exception is an app whose default workspace, where requests with customers' own access tokens run, is archived as well. The Console can't select a new service account then, so contact Anthropic support.